**If I switch off Claude Code Review for a GitHub organization, I figure the repos I added by hand will keep getting reviews. Correct?**

No, they're turned off too. Selecting **Off** on the organization's row disables Code Review for that GitHub organization, and that includes repositories in it that you added one at a time. To do it, go to **Organization settings > Claude Ship** on claude.ai, click **Edit** on the organization's row in the **Repositories** table, and select **Off**. If you only want to stop reviews in particular repositories, leave the organization's row alone and turn off the **Code review** switch in each repository's own **Edit** dialog.